Marek wants his memory store's overnight reorganization to finish sooner, and he notices that the request schema lists a `"fast"` speed value.

That value won't work for this job. In the Claude API, `POST /v1/dreams` starts a dream, an asynchronous job that reorganizes a memory store from past sessions, and dreams accept only `speed: "standard"`, which is the default. The `model` parameter takes either a model ID string or an object with `id` (1 to 256 characters) and an optional `speed`. With a placeholder ID, the two forms are:

```json
"model": "<model-id>"
```

```json
"model": {"id": "<model-id>", "speed": "standard"}
```

The dream uses that model for all of its work. Marek's parser should expect an object in the response, even when he sent a plain string. The endpoint is in beta (`anthropic-beta: dreaming-2026-04-21`), and the Dreams API is in research preview.